**Who to ask when you want to run Managed Agents on your own server**

A team that wants to host Claude Managed Agents itself starts by contacting its Anthropic account team, which handles access requests for self-hosted Claude Managed Agents. Check first whether one of your Claude Console organizations already has access. If one does, the steps are signing in to the Console and selecting that organization as the current one.